**How to shape the tool surface of an MCP integration**

In the Model Context Protocol (MCP), a server securely exposes capabilities as tools, while the client, meaning the AI agent, orchestrates them and manages context. These steps come from Anthropic's April 22, 2026 design advice.

1. **Make the server remote.** Only a remote server runs across web, mobile and cloud-hosted agents, and Anthropic says every major client is optimized to consume one.

2. **Group tools by what the agent is trying to do.** Avoid wrapping your API one-to-one. Anthropic finds that fewer, well-described tools consistently outperform exhaustive API mirrors, and the aim is a task finished in a couple of calls. Its example: one `create_issue_from_thread` tool beats `get_thread` + `parse_messages` + `create_issue` + `link_attachment`.

3. **Switch to code orchestration if the surface is very large.** A service with hundreds of distinct operations, such as Cloudflare, AWS or Kubernetes, likely cannot be covered by intent-grouped tools. Expose a thin set of tools that accepts code instead. The agent writes a short script, your server runs it in a sandbox against your API, and only the result comes back. Cloudflare's MCP server is Anthropic's reference example: two tools, `search` and `execute`, cover about 2,500 endpoints in roughly 1K tokens.

4. **If you build the client, disclose tools progressively.** Tool search defers tool definitions rather than loading them all upfront, so the agent searches the catalog at runtime and pulls in relevant tools when it needs them. In Anthropic's testing, this tended to cut tool-definition tokens by 85%+ while maintaining high selection accuracy.